A consultant advises a car dealer, a dental clinic, an online store and a technical college. Each asks whether automated messaging agents suit its kind of work, and she wants examples for all four.

The Claude Platform case study on Vambe, a Chilean conversational AI startup, describes Claude-powered Vambe agents in each sector. Car dealerships use them within WhatsApp to qualify leads and guide customers through vehicle selection, financing options and test-drive scheduling. Healthcare clinics use them for appointment scheduling, reminders and patient follow-ups, and some clinics reduced no-shows by up to 60%. In e-commerce and retail they support personalized product recommendations and real-time order assistance. Educational institutions rely on them to guide prospective students through program discovery, enrollment and financial aid queries.